Fast mode's ramp limits are a second source of `429` errors for Claude API requests sent with `speed: "fast"`, alongside the fast mode rate limit. They concern growth in usage: following a sharp increase in fast mode traffic, requests can be rejected with `429`. This can happen while the organization remains below its fast mode rate limit. Fast mode has these ramp limits as its own.